**Worked example: a peer benchmarking request**

Suppose a user asks Claude to benchmark a company against its peers, names 7 competitors, asks for a slide titled "Overview and Competitive Scope", and wants an embedded chart for 2015-2025. This matches the competitive-analysis skill in Anthropic's anthropics/financial-services repository, which triggers on wording such as "benchmark X against peers", "build a market map" and "who are the competitors to X". The skill is also meant for competitive landscapes, competitor analyses, peer comparisons, market positioning assessments, strategic reviews and investment memo decks.

*Scoping.* The skill checks four points. The competitor set is settled, because named companies are used exactly; a reply like "the usual suspects" would have called for a proposed set and confirmation. Three points may remain open: whether the deck centers on one target or sets the companies side by side, whether the audience wants a quick read or a full primer (market sizing, industry economics, history), and whether bull/base/bear scenarios and signposts are needed. If the user says this is a strategic review and not an investment thesis, the scenarios are skipped.

*Outline.* Claude is to present slide titles with one-line content notes and build nothing until the user approves, because redoing 10-20 interlocking slides is costly. The skill suggests the `ask_user_question` tool for choosing a 2×2 matrix, radar or tier diagram, and for grouping competitors by business model, segment or posture.

*Build.* Prompt fidelity now applies. The title stays "Overview and Competitive Scope" and does not become "FY2024 Competitive Landscape". The chart is a real chart object with data labels. All 7 competitors and every year from 2015 to 2025 appear. Had the user written "surpasses DoorDash 4:1, Lyft 8:1", those ratios would be used, not "7.6x Lyft".